**Q: What does the claim-chart skill in Anthropic's litigation-legal plugin list for 10b-5 securities fraud, and which cases does it cite?**

The §10(b) / Rule 10b-5 template rests on *Dura Pharmaceuticals, Inc. v. Broudo*, 544 U.S. 336 (2005) and *Stoneridge Inv. Partners v. Scientific-Atlanta*, 552 U.S. 148 (2008). It lists six baseline elements:

1. Material misrepresentation or omission (omission actionable when there is a duty to disclose)
2. Scienter (intent to deceive, manipulate, or defraud, or at minimum recklessness)
3. Connection with the purchase or sale of a security
4. Reliance, presumed under fraud-on-the-market per *Basic Inc. v. Levinson*, 485 U.S. 224 (1988)
5. Economic loss
6. Loss causation (the misrepresentation caused the loss)

Confirm this baseline against the controlling law before mapping.